# Who supplies what: an ownership map for a custom browser driver

Teams that write their own driver for the beta browser toolset in Anthropic's Python or TypeScript SDK need to know which pieces are theirs. Anthropic's example driver, `MyBrowser`, shows the split.

**The base class belongs to the SDK.** A driver subclasses `BetaAbstractBrowserToolset20260801`.

**The automation layer is yours.** `MyBrowser` stores an object called `backend`:

```python
class MyBrowser(BetaAbstractBrowserToolset20260801):
    def __init__(self, backend, **options):
        super().__init__(**options)
        self.backend = backend
```

That object represents your own wrapper over a browser automation library such as Playwright.

**The members are your choice.** Members are the actions Claude can call, and you override those your browser supports. The example overrides `navigate`, `screenshot` and `left_click`. A member left unimplemented is sent to the API as disabled.

**The state report is yours and is mandatory.** Whatever members a driver has, it also needs `_browser_state` in Python or `browserState` in TypeScript. This method returns the open tabs and what changed since the previous report.

**The URL policy is yours to write.** It is the check the SDK applies to `navigate`. The one that accompanies `MyBrowser` is an example only.

**The loop can belong to either side.** The example runs on the SDK's tool runner with early start, the option that lets a call begin while the response is still streaming. The runner is not required. You can write the agentic loop yourself, pass the driver in `tools`, and answer every member call with `tool_result` in Python or `toolResult` in TypeScript. Taking the loop also means taking on the browser use tool's rule to stop running calls at the first failure in a turn.